**Keeping native 1M-window models at 200K in Claude Code**

A Claude model whose context window is natively 1M can be held to 200K in Claude Code, with auto-compaction enforcing the limit. From version 2.1.223, dated August 6, 2026, this covered all Claude models with a native 1M window and no longer depended on a fixed list. If auto-compaction isn't keeping the session to 200K, a warning shows at startup. The variable that controls the behavior is `CLAUDE_CODE_DISABLE_1M_CONTEXT`.